**Q: My team runs a few Python services and someone mentioned a Logfire plugin for Claude. What is it, and who's behind it?**

Logfire is a plugin listed in the Claude marketplace, and Pydantic is the company that makes it. Its job is to add Logfire observability to Python applications, which means giving you a view into how your application behaves while it runs. Since your services are written in Python, they match the kind of application the plugin targets. Pydantic's listing also says the plugin offers auto-instrumentation for a set of Python libraries, naming FastAPI, httpx, asyncpg and SQLAlchemy among them. You can find it under plugins at claude.com/marketplace/plugins/logfire.